**`io.modelcontextprotocol/tasks`**

`io.modelcontextprotocol/tasks` is the extension identifier used to negotiate MCP Tasks, the Model Context Protocol extension for asynchronous, long-running operations. The client includes it in its per-request capabilities, and the server advertises the same extension in its own `server/discover` capabilities. On the client side, the identifier goes under `extensions` in the request's `_meta`:

```jsonc
{
  "jsonrpc": "2.0",
  "id": 1,
  "method": "tools/call",
  "params": {
    // Other fields...
    "_meta": {
      // Other fields...
      "io.modelcontextprotocol/clientCapabilities": {
        "extensions": {
          "io.modelcontextprotocol/tasks": {},
        },
      },
    },
  },
}
```